Priya runs finance operations and has packaged her invoice-summary instructions so an AI agent can reuse them. Her test results look excellent, but a colleague notices that checks like "a summary file exists" succeed even when the agent gets none of her instructions.

Her package is an Agent Skill, and the Agent Skills eval workflow covers this case. Each test case runs twice, once with the skill and once without it, and the outputs are graded against assertions, which are verifiable statements about what the output should contain. After computing the benchmarks, Priya should find every assertion that always passes in both configurations and remove or replace it. The model handles those checks fine without the skill, so they tell her nothing useful. Leaving them in inflates the with-skill pass rate without reflecting the value her skill actually adds.